**Why a launch memo stays out of shared tickets**

Privilege over a launch review memo may be waived if the whole document lands in a tracker ticket that engineers, product managers and other non-legal roles widely share. Jira and Linear tickets are the named cases. For that reason the full memo should be kept out of any broadly shared ticket. The caution comes from the launch-review skill, part of the product-legal plugin that Anthropic publishes in its claude-for-legal repository on GitHub.